**Quarterly mode and 1099 mode in tax-prep, compared**

The `/tax-prep` skill in Anthropic's small-business plugin (anthropics/knowledge-work-plugins) has a `--mode` argument with three values: `quarterly`, `1099` and `both`. A second argument, `--year`, falls back to the current year. When no mode is supplied, the date decides: `both` from October through January, `quarterly` in the remaining months.

| | `quarterly` | `1099` |
|---|---|---|
| Period that `month-end-prep` covers in Step 1 | Year-to-date (YTD) through the last completed quarter | The full tax year |
| Input to `tax-season-organizer` in Step 2 | Closed-books YTD net income | Reconciled payee-level payment detail |
| Output | Estimated-payment breakdown with due date and full assumptions table | 1099-NEC candidate list with W-9 status, and a missing-W-9 action list |

A 1099-NEC is the US form for reporting contractor payments, and a W-9 is the tax information form collected from a payee.

The two modes share their first step. Step 1 hands forward reconciled YTD net income, reconciled vendor and contractor payment detail, and a list of unresolved items, and Step 2 may use only those reconciled figures.

In `both` mode the order is fixed. The 1099 work comes first because it generates the action items with the earliest deadline, and the quarterly estimate follows.

The skill also tells Claude to say where a number came from, meaning closed books through a given date and not the raw register. Its example for a business called Okonkwo Mechanical reads: "Q3 estimate: USD 7,240, due September 15. Built on USD 92,000 YTD net through the June close. Assumes a 22% bracket and sole proprietorship — confirm both with your accountant."